A workspace ID travels as a header when the Claude Platform on AWS example registers an OpenTelemetry destination with `POST /v1/organizations/telemetry_destinations`. Beyond the SigV4 credentials, that request declares a JSON content type, sets `anthropic-version` to `2026-10-21`, and passes the value stored in `$ANTHROPIC_AWS_WORKSPACE_ID`. The header that carries this value is `anthropic-workspace-id`, written in curl as:

```bash
-H "anthropic-workspace-id: $ANTHROPIC_AWS_WORKSPACE_ID"
```